# Incident Review: `ant` Calls That Never Reached the AWS Gateway

**Summary.** An engineer meant to run Anthropic's `ant` CLI against Claude Platform on AWS (supported from `ant` 1.42.0), but AWS was not the active credential. The shell held these variables:

```sh
AWS_REGION=<region>
ANTHROPIC_PROFILE=<name>
ANTHROPIC_BASE_URL=<gateway override>
```

**Cause 1: nothing selected AWS.** `AWS_REGION` by itself doesn't switch `ant` to AWS. Selection comes from the AWS workspace ID, the `--aws-region` flag or an AWS API key. The engineer added `ANTHROPIC_AWS_WORKSPACE_ID`.

**Cause 2: another credential outranked AWS.** `ANTHROPIC_PROFILE` still won. Each of the following beats the AWS settings and must be unset or left out:

- `ANTHROPIC_API_KEY` and `ANTHROPIC_AUTH_TOKEN`
- `ANTHROPIC_PROFILE` and the `--profile` flag
- Workload Identity Federation variables
- `ANTHROPIC_GOOGLE_CLOUD_PROJECT`, `ANTHROPIC_GOOGLE_CLOUD_WORKSPACE_ID` and `ANTHROPIC_GOOGLE_CLOUD_LOCATION`

**Cause 3: the URL override was the wrong one.** Once AWS is selected, `ant` uses neither `--base-url` nor `ANTHROPIC_BASE_URL`. The gateway URL is overridden with `--aws-base-url` or `ANTHROPIC_AWS_BASE_URL`.

**Why the preflight check missed it.** The team's wrapper ran `ant auth status && echo ready`. That command shows which credential source and profile won, but it reports status only, and its exit code isn't a health check. The printed output is what confirms whether AWS is active.

**Corrected shell.**

```sh
unset ANTHROPIC_API_KEY ANTHROPIC_AUTH_TOKEN ANTHROPIC_PROFILE
export AWS_REGION=<region>
export ANTHROPIC_AWS_WORKSPACE_ID=<workspace-id>
export ANTHROPIC_AWS_BASE_URL=<gateway override>
ant auth status
```

**Follow-up.** The team noted that `ant beta:worker` doesn't read the AWS settings at all, so this fix has no effect on that command.